A script can approve its own tool call in a Claude Managed Agents session (beta) if it gets hold of an API key, a Claude API access token or a self-hosted worker's cloud credentials, which is why it must have access to none of them. The cause is how the TypeScript reference custom tool loop, the client loop that answers tool calls, decides approvals. It lets another client or a previous run of the process answer too, and goes by whichever `user.tool_confirmation` event was processed first for the call, regardless of sender.